`cc-plugin-sec-default` is the mod to look for when checking whether Claude Code's built-in guard is loaded. The guard by default keeps a user's mod (a plugin that handles events inside Claude Code) from approving tool calls your rules would stop. On Claude Code v2.1.333 or later, start a local terminal session, open `/plugin`, and search the **Built-in** tab for that name. A check mark on the **Security default** row means the guard is loaded in that session. If the row is missing or reads `off by your organization`, the guard isn't loaded there.